A maintenance coordinator wants to handle his AppFolio work from Claude. Before he connects anything, his supervisor asks him a plain question: what decides what Claude may do on his behalf?

The listing for AppFolio Realm-X, the connector in the Claude marketplace that lets AppFolio users operate their portfolio from Claude, answers in one sentence: "Your AppFolio user permissions securely govern all activity." By the listing's account, the control is the set of permissions attached to the coordinator's own AppFolio user.

The word "all" matters because the listing describes a wide range of activity. It covers data analysis, reports and presentations, complex workflows that run in AppFolio, and actions across leasing, maintenance, accounting, and communications. The coordinator can tell his supervisor that, according to the listing, each of those activities through the connector falls under his AppFolio user permissions.